Where static keys aren't permitted, Claude Desktop on 3P (third-party inference) can still authenticate to Anthropic's Claude API. Instead of placing a fixed key in the managed configuration, the administrator supplies an executable that retrieves a short-lived credential while the app is running. This executable is called a credential helper. With `inferenceProvider` set to `anthropic`, the administrator points the app to it through the `inferenceCredentialHelper` key.